A restaurant group wants Claude to look up stock in its inventory service without changing any records. The developer's idea is to block the methods that write data one by one. The Claude Tag API (beta, Claude Enterprise organizations only) has a direct way to let only some HTTP methods through: list them in an allow entry that names the host. An allow entry is a Bundle's domain entry with the action `{"type": "allow"}`.

```json
{
  "match": {
    "hosts": ["inventory.example.com"],
    "methods": ["GET", "HEAD"]
  },
  "action": {"type": "allow"}
}
```

One caveat affects the result. A method missing from this list, such as `DELETE`, still goes through if a credential or another allow entry matches the request. The developer should check for credentials and allow entries that also match this host.